How does a monitoring agent learn which cases to follow? A litigation support analyst asks this because the firm's case list already lives in a docketing system that everyone treats as authoritative. The `docket-watcher` managed agent in Anthropic's anthropics/claude-for-legal repository gets its portfolio from the deploying team's litigation-legal configuration. It reads `matters/_log.yaml`, plus the per-matter `docket_id` and `court`. Loading this portfolio is one of the steps required before the cookbook works in production. For a firm like the analyst's, where a docketing system is the source of truth, the README gives two options: front that system with an MCP, or run a scheduled sync into the config path. With either one, the matter information comes from the system that the firm already maintains.